# Before and after: repairing a stock price tool definition for Claude

Suppose an application built on the Claude Messages API with Claude Opus 5.6 defines `get_stock_price` with the description "Gets a price," and its validation code rejects a call that lacks the required `ticker` parameter. The repair has a runtime part and a development part.

**At runtime**, the application answers the bad call with a `tool_result` block that names the problem, for example "Missing required parameter: ticker", and sets `"is_error": true`. Claude can then issue a corrected call. That flag serves a second case too: it is also set when a valid call reaches the tool and the tool throws an error during execution.

**In development**, the definition is revised. An invalid call most often signals that Claude lacked information about how to use the tool, so the `description` grows. The revision also enables strict tool use with `"strict": true`, which makes each completed call match the tool's `input_schema`.

```json
{
  "name": "get_stock_price",
  "description": "Retrieves the current stock price for a given ticker symbol. The ticker symbol must be a valid symbol for a publicly traded company on a major US stock exchange like NYSE or NASDAQ. The tool will return the latest trade price in USD.",
  "strict": true,
  "input_schema": {
    "type": "object",
    "properties": {
      "ticker": {
        "type": "string",
        "description": "The stock ticker symbol, e.g. AAPL for Apple Inc."
      }
    },
    "required": ["ticker"]
  }
}
```

The two edits do separate jobs. The longer text explains the tool's purpose and limits, and the strict setting holds completed calls to the schema.